An open-source volunteer has edited several files in Anthropic's finance plugins and renamed one of them. Before she sends her changes, she wants to be sure that nothing now points at a missing file and that no copies have fallen out of step.

Contributors to the anthropics/financial-services repository (Claude for Financial Services) are told to run this before pushing:

```bash
python3 scripts/check.py
```

The script does three things. It lints every manifest, it verifies that all cross-file references resolve, and it fails if any bundled skill has drifted from its vertical source. Drift is possible because a skill is authored once under `plugins/vertical-plugins/<vertical>/skills/`, and each agent keeps a synced copy under `plugins/agent-plugins/<slug>/skills/`. A separate script, `python3 scripts/sync-agent-skills.py`, propagates a skill to the agents that bundle it.